**Where Claude Code review findings appear**

The form of a `/code-review` result depends on how you run Claude Code. You get the findings as reply text in two cases: a terminal session, in which a forked subagent performs the review, and a `-p` run that outputs text or JSON. A host application that asks for the findings list, the desktop app being one, gets them another way, whatever effort level you chose. There, Claude delivers the findings through the `ReportFindings` tool.